Four colleagues at a small accounting firm will meet the same candidate, and the office manager wants one document that keeps them working from a shared plan. The interview guide in the worked example for the job-post-builder skill, part of Anthropic's Small Business plugin, shows what such a document holds. It follows the reference file `interview-guide-structure.md`.

The guide opens with a role summary, one paragraph reminding interviewers what they are assessing. Next comes a stage map, which lists each stage, each interviewer and each competency (the skill being assessed). Every interview stage then gets its own section; the made-up Senior Product Manager sample has three: a recruiter screen, a hiring manager deep-dive and a senior PM panel. A scoring rubric and a debrief guide close the document, covering how candidates are rated and how interviewers discuss their scores afterward.